**Q: Can I point Create Plugin at the marketplace that syncs from our repo? And what happens if I skip the marketplace altogether?**

A synchronized marketplace won't work. The optional `marketplace_id` parameter of Create Plugin (`POST /v1/organizations/plugins`) in the Claude Plugins API takes an ID prefixed `marketplace_`, and it must identify an organization-owned `manual` marketplace. A `manual` marketplace is one whose Plugins are uploaded rather than synchronized from a repository.

If you omit `marketplace_id`, the Plugin is created in your organization's library marketplace. That is also an organization-owned `manual` marketplace, and it is created on first use, so you don't need to set it up before the first upload. The Plugins API is available to Claude Enterprise organizations only.